A freelance developer cloned the workshop twice, and now his browser shows only "Cannot GET /view". In Agent Battle, Anthropic's Minecraft workshop on Claude Managed Agents, that error means a stale bot from an earlier clone is holding port 8088. Running `./setup.sh --restart`, or typing `/cwc-fix` in Claude Code, clears it.

`/cwc-fix` is also the general remedy when anything breaks. The blunter option is:

```bash
./setup.sh --restart && rm -f .agent_cache.json
```

A different message, "bot is not connected to the relay", means the bot lost its connection to the event server. It reconnects automatically within seconds, so he should wait first and run `./setup.sh --restart` only if the problem persists.